Lucia, a corporate development manager, was sent a GitHub link to Anthropic's finance tools for Cowork. She has stared at the repository page for ten minutes and cannot work out how to make the tools appear in her app.

The link is meant to be added to Cowork as a marketplace, from which the financial services plugins can be browsed and installed. The steps are:

1. Open the Claude Desktop app and select the Cowork tab in the mode selector.
2. Select "Customize" on the left sidebar, then "Browse plugins".
3. Select "Personal", click the "+" button, and select "Add marketplace from GitHub".
4. Enter the repository URL: `https://github.com/anthropics/financial-services`

The available financial services plugins then show up in her marketplace. Installing them is the next step, beginning with the financial analysis core plugin.